An outdated client library is one setup problem to clear before running the Claude Cookbook notebook on Claude Skills from October 14, 2025. The remedy has two steps. First, run this command:

```bash
pip install anthropic>=0.71.0
```

Second, restart the Jupyter kernel, since that restart is what makes the notebook load the newly installed release. The minimum that the notebook needs is version 0.71.0 of the `anthropic` SDK for Python.